`output_tokens` and `output_tokens_details.thinking_tokens` are two fields under `usage` in a Claude Messages API response. The first gives the output token count for the call, and the second gives the number of tokens that Claude used for thinking. In the Python SDK, Anthropic's example allows for the details object being absent and falls back to zero:

```python
output = response.usage.output_tokens
details = response.usage.output_tokens_details
thinking = details.thinking_tokens if details else 0
```

Here `response` is the value returned by `client.messages.create`.